**One slow call among several in a Claude response**

Suppose a Claude API response contains several tool calls and one of them, such as a test run through a custom tool, takes minutes. With a model that supports async tools and the wait tool (`wait_20261101`) declared in `tools`, the application can answer the slow call immediately and deliver its outcome when it's ready:

```json
{
  "type": "tool_result",
  "tool_use_id": "toolu_01",
  "content": "Started job 12. The tests are still running.",
  "status": "running"
}
```

Results for the remaining calls go in that same message. Multiple calls in one response are called parallel tool use, and the call marked `running` is an async tool call.